**Q: Two products, one team: a literature-review bot and a bug-fixing bot, both on the Claude API with the advisor tool. Same amount of prompt work for each?**

Expect to spend it on the bug fixer. The advisor tool (beta) lets a faster executor model consult a higher-intelligence advisor model mid-generation, and it ships with a built-in description. That description nudges the executor to call the advisor near the start of complex tasks and whenever it runs into difficulty. Research tasks like your literature review typically need nothing more.

Coding differs. In some domains, coding in particular, the executor tends to call the advisor too rarely when the system prompt says nothing about it. Give the bug-fixing bot explicit system-prompt guidance on when to consult the advisor.